**Q: I'm in bypass mode in Claude Code, so nothing should prompt me, yet Claude asked me to confirm when finishing a login to an MCP server. Why? And what about `dontAsk` mode?**

That prompt is intended. Claude Code 2.1.323 (November 12, 2026) changed the tool Claude uses to finish signing in to an MCP (Model Context Protocol) server so that it asks you to confirm, and it does so even in bypass and auto modes. Where nobody can be asked, with `dontAsk` mode as the named example, that confirmation can't be given, so use the `/mcp` command for the sign-in instead.